`classifier_verdict` is an attribute on Claude Code's `tool_decision` OpenTelemetry event. Events where it is present show that the auto mode classifier allowed or blocked a tool call, or that Claude Code denied the call without a classifier verdict. In a denial without a verdict, the value is `"no_verdict"` or `"unavailable"`. The related key attributes are `permission_mode` and `tool_name`, and `classifier_category` appears when `OTEL_LOG_TOOL_DETAILS=1` is set.